**Wiley Scholar Gateway for Claude: questions and answers**

**Which tools does the Wiley Scholar Gateway connector provide?**
It provides two. Their exact names are `search_wiley_fulltext` and `getUsageLimit`. The two identifiers follow different naming styles: the first is lowercase with underscores, and the second runs its words together with a capital U and a capital L.

**What body of literature does it search?**
The connector draws on Wiley journals, and it searches their current literature. The aim is for answers to be backed by evidence and accompanied by complete metadata, which is the identifying information about each source used.

**What does it change about Claude's responses?**
Its Claude marketplace listing says that Wiley Scholar Gateway enables Claude to ground its responses in peer-reviewed sources. Peer review is the evaluation of scholarly work by other experts in the field. The listing adds that the responses include citations that can be verified, along with DOI links, where DOI stands for digital object identifier.

**Where is the connector listed?**
Wiley Scholar Gateway appears in the Claude marketplace at claude.com/marketplace/plugins/scholar-gateway. That page carries an "Add to Claude" link, a short description, and the names of the two tools.